`GET /v1/organizations/analytics/usage` and its sibling `GET /v1/organizations/analytics/cost`, the beta Usage and Cost Analytics API on Claude Platform, accept only a limited window of history. The start date must fall on or after 2026-01-01 and within the last 456 days. Anything earlier belongs to the legacy Admin API reports, `GET /v1/organizations/usage_report/messages` for tokens and `GET /v1/organizations/cost_report` for spend, which have no date floor. Availability of the legacy pair depends on the platform: Console organizations have both, Claude Models on Google Cloud (Anthropic managed) has the usage report only, and Claude Platform on AWS has neither.